No unit price and no total for the job quantity can appear on a make-to-order quote as long as a required rate is unset, "not from standard cost, not from price history, not as a ballpark." What the estimator receives instead is a cost built as far as the available figures allow, with the absent rate (labor or burden, for example) identified and the blocked lines listed. Filling the gap with a believable number is forbidden. These instructions to Claude come from quote-build, the quoting skill in Anthropic's Claude for Manufacturing plugin.